Paying double the base price of Claude Opus 5.6 is worth considering when a task demands hard reasoning, when an agent works over a long horizon, or when higher effort on Opus 5.6 has not brought eval results up to the bar. The step up moves pricing from $4 input and $20 output to $8 input and $40 output per million tokens, while comparative latency stays at Moderate. The model on the other side of that step is Claude Fable 5.2 (`claude-fable-5-2`). If zero data retention is in place, the data retention requirements should be checked before switching.